An option that openly describes itself as turning something off does what its documentation intends, so it never merits attention, by itself or in any combination. The real target is implicit interaction: two enabled features, one of which makes the other unusable while its code remains reachable, or implicitly shuts off a security-sensitive piece of it. Only such unintended joint effects qualify as findings in the Configuration Interaction Audit, stage 3 of the Claude Security plugin's attack-surface-analysis skill for Claude Code.